**Q: Is network access blocked during `claude plugin eval`?**

Not as a whole. A Claude Code plugin eval run has no network sandbox outside shell commands, so the answer depends on what makes the request:

- **Shell commands you grant** run under the sandbox's network rules.
- **A `WebFetch(domain:…)` grant** reaches the named domain directly.
- **The plugin's own hooks and real MCP servers** can reach any host.

The last item matters most when deciding what to evaluate. The run's isolation limits the agent under test and is not a boundary against the plugin's code, so use `claude plugin eval` only with plugins you trust.